Task 1 of the initiating-coverage skill, from Anthropic's anthropics/financial-services repository, extracts a defined set of key information about a company. The list covers founding date, headquarters and employee count; revenue size and growth trajectory, if available; product portfolio and pricing; customer segments and case studies; management backgrounds and track records; competitive landscape and market share; industry trends and growth drivers; and regulatory considerations. Financial metrics stay high-level and are taken from the prose of the 10-K filing, without detailed extraction.